**Q: I summed per-team costs from the Claude Enterprise cost report and got more than the whole organization spent. How?**

Team rows overlap. With `group_by[]=rbac_group_id` on `GET /v1/organizations/analytics/cost_report`, a user in several RBAC groups (teams) contributes their full usage to each group's row, so the sum can exceed the organization total. For the true total, run the same query without `group_by[]`.

The `rbac_group_id` field is populated only under that grouping. It uses the tagged `rbac_group_...` spelling, which you can pass straight back as an `rbac_group_ids[]` filter value. A null value marks the single unassigned row: users who were in no group on that UTC day.

This legacy endpoint requires a Claude Enterprise plan and `read:analytics`; new integrations use `GET /v1/organizations/analytics/cost`.